Generous access at the outset, trimmed later to fit an organization's admin preferences, is the pattern Anthropic sees in the teams that benefit most from having Claude in their shared channels. For a rollout, Anthropic recommends a baseline profile applied to a handful of channels first, followed by a review of the audit trail. Further access is then added one deliberate grant at a time, where the work warrants it. This guidance concerns Claude Tag and its agent identity access model.